**Three possible authors of `user.custom_tool_result`**

`user.custom_tool_result` carries the outcome of a custom tool call, and its `user` prefix doesn't identify the sender in a Claude Managed Agents (beta) session with async tools. Your client sends it when a tool completes. The server writes it too, when it closes a call, such as at an interrupt. A script, one of the short programs that the agent writes to make its calls, can also send it. Client logic must allow for all three origins.